**Q: Zoom Meeting SDK, Linux, transcription bot. What goes in the init call?**

Fill an `InitParam` with three values and pass it to `InitSDK`. This is the first step of the transcription bot pattern in the Meeting SDK Linux guide of the Zoom plugin, found in Anthropic's knowledge-work-plugins repository:

```cpp
InitParam init_params;
init_params.strWebDomain = "https://zoom.us";
init_params.enableLogByDefault = true;
init_params.rawdataOpts.audioRawDataMemoryMode = ZoomSDKRawDataMemoryModeHeap;
InitSDK(init_params);
```

`strWebDomain` is set to `https://zoom.us`, `enableLogByDefault` is set to `true`, and the audio raw data memory mode is `ZoomSDKRawDataMemoryModeHeap`. The guide labels initialization as stable across versions, unlike the later join step, where it advises checking your SDK version for the exact field names.